**Paging through Jira Cloud search results**

Up to 5000 results can be asked for in one Jira Cloud search call, but only when the request wants just `id`/`key`; the default `maxResults` is 50. To walk through a long result set, take the `nextPageToken` from each `{issues, isLast, nextPageToken}` response and send it with the next request, stopping when it no longer appears. The response never says how many issues match in total. The `jira-api` skill of Anthropic's Jira plugin (anthropics/claude-tag-plugins) documents this behavior for `/rest/api/3/search/jql`.